Scheduled tasks in the unified Claude experience, which brings chat and Cowork together, are encrypted with a Claude Enterprise organization's customer-managed encryption key (CMEK). The key covers each task's name, its instructions, and the content of its runs. Cloud runs have two limits under CMEK. They produce no OpenTelemetry export, because export from Cowork sessions in the cloud is off. They also can't use a member's computer, because the Computer access setting is off and can't be turned on.